**Decision guide: assigning, judging and retiring agents, from Slack's experience**

These questions draw on Anthropic's conversation with Jaime DeLanghe, Chief Product Officer at Slack, about human-agent teams.

**Does the agent have a defined role?** A fleet of specialized Claude agents can feel disorienting to someone whose mental model is a one-on-one chatbot. DeLanghe thinks of agents as "kind of like coworkers," so each should have clear goals and focus areas, as human teammates have roles and responsibilities.

**Is the task routine and transactional?** Route it to a general agent instead of expecting people to remember a specialized tool. Filing a help desk ticket and pulling last week's metrics into a status update are the article's examples.

**Is it a recap, an escalation, meeting prep or a web roundup?** Let an agent build it as a start-of-day briefing, with human review.

**Who sets priorities?** Humans lead prioritization, while humans and agents triage together in a shared channel. Small signals can trigger work: an emoji reaction in DeLanghe's channel puts an item on the list for an agent to pick up.

**Can users say what the agent is for?** If they cannot, it may be time to retire it. DeLanghe warns that when an agent's value feels mandated instead of clearly felt and understood by its users, "it's really hard to remember what the thing is for."

**Does heavy usage show value?** The article says to measure outcomes, not activity. Token usage tells you the lights are on, which is important to know but not sufficient. DeLanghe, who has grappled with measuring productivity since her early days at Slack, draws on message counts: more messages can mean that people cannot find what they need or cannot say what they mean the first time.